**We already resume paused turns on our Claude message threads with an empty `messages` list. If we also enable Resumable Messages, does that logic carry over unchanged?**

Don't assume so. Message threads and Resumable Messages are both beta features of the Claude API. The usual thread procedure for `pause_turn` is a continue request from the paused response's `id` with `"messages": []`, and a full replay on a 404.

Once a request enables Resumable Messages, other steps apply after three kinds of stop: `max_tokens`, `server_timeout` and `pause_turn`. For those stops, follow the guidance on message threads within "Resumable Messages with other features" instead of the standard thread steps, and review your stop handling before turning both features on together.